To run pyvar's 40 liquidity-risk functions from Claude on the live pyvar.com API, a user adds a marketplace plugin that contains exactly one skill. According to the Claude marketplace listing, that skill carries out the functions on pyvar.com's live API. It is called `pyvar-liquidity-risk`, and the plugin that includes it is Pyvar Liquidity Risk.